**Making a long request resumable from the start**

To let the Claude API pause a long answer and hand back a token for continuing it, the opening request has to opt in. No token exists yet, so none is sent. Opting in takes the beta header `resumption-2026-10-08` and the body field `"resumption": {"type": "enabled"}`, which together enable Resumable Messages, a beta feature. This Python SDK call streams from `claude-opus-5-6` and collects the result with `get_final_message()`:

```python
import anthropic

client = anthropic.Anthropic()

with client.beta.messages.stream(
    model="claude-opus-5-6",
    max_tokens=32768,
    messages=[{"role": "user", "content": "Write a 20,000-word guide to SQL indexes."}],
    resumption={"type": "enabled"},
    betas=["resumption-2026-10-08"],
) as stream:
    response = stream.get_final_message()

print(response.stop_details)
```